A finance trainee at a shipping company is handed a liability account held in a foreign currency and asked to lay out its month. She is unsure which movements are added, which are subtracted, and where currency effects go.

The roll-forward skill in Anthropic's anthropics/financial-services repository fixes the layout. GL means general ledger and FX means foreign exchange.

```
Beginning balance (per prior-period close)      X
  + Additions / new activity                    A
  + Accruals booked this period                 B
  − Reversals of prior accruals                (C)
  − Payments / settlements                     (D)
  ± Reclasses / adjustments                     E
  ± FX translation                              F
Ending balance (per GL at period end)           Y
```

New activity and this period's accruals are added. Reversals of prior accruals and payments or settlements are subtracted. Reclasses or adjustments and FX translation can go either way, so her currency effect sits on line F with whichever sign applies.